Recurring meetings, meaning meetings that repeat on a schedule, became supported in Anthropic's Outlook add-in with the update of December 16, 2026. The change arrived together with the option to save writing-style feedback for future email drafts. Both were additions to the product that Anthropic calls Claude for Outlook.